Every night a scheduled Python script at a bookshop submits blurb-writing prompts to Claude in bulk. Lucia, who looks after it, wants a failed submission to leave a readable message and let the rest of the script decide what to do, with no crash halfway through.

Her script uses the Message Batches API through the Anthropic Python SDK. The Claude Cookbook example (October 8, 2024) handles errors at creation by wrapping the `client.beta.messages.batches.create` call in `try`/`except`. Success returns the new batch's ID, and failure prints the error and returns `None`:

```python
import anthropic

client = anthropic.Anthropic()

def submit_batch(batch_requests):
    try:
        response = client.beta.messages.batches.create(requests=batch_requests)
        return response.id
    except Exception as e:
        print(f"Error creating batch: {e}")
        return None
```

Lucia checks the returned value for `None` before she polls. This guard covers creation only, and each request's own outcome appears later in `result.result.type` when she reads the results.